**A 40-person company purchases Claude API access from our platform. What details describe them when we register them, and do we register all 40 people?**

Register the company once: a company that is your customer gets a single user profile, the Claude API's record of an end customer, and its staff don't each need one. In the Python SDK's `client.user_profiles.create` call you can supply the company's `name`, set `access_type="passthrough"` because it buys API access from you, and nest a `reference_id` inside `external_user_details`:

```python
profile = client.user_profiles.create(
    name="Example Corp",
    access_type="passthrough",
    external_user_details={"reference_id": "cust-123"},
)
```

Had the company been using your product instead of buying access, you would leave `access_type` out and get the default, `application`. Keep the returned `uprof_` ID on your customer record, since the call isn't idempotent.